"What if it starts changing files before I've agreed with the approach?" asks Mei, a data engineer who looks after a pipeline that several analysts depend on. She is willing to let an AI agent fix a bug, provided she sees its intentions first.

Claude Code has plan mode for this. Plan mode lets the user review Claude's strategy before it executes, so Mei can read the proposed approach while nothing has yet been carried out.

Anthropic teaches the practice in its "Claude Code: Foundations" webinar, a one-hour introduction for newcomers. Plan mode appears in the part about giving Claude Code its first task, together with installing the CLI, pointing it at a real repo, and running the agentic loop of read, plan, act and observe on a live bug.